Before every statistics problem set, Tomás opens whichever chatbot a friend mentioned last and pastes in question one. He has never stopped to ask what the problem set is supposed to teach him, or whether the tool suits studying at all.

The step he skips is called Delegation in Claude Academy's AI Fluency for Students course. It is one of the 4Ds, alongside Description, Discernment and Diligence. In a learning context, Delegation has two parts: maintaining problem awareness about what the student is trying to learn, and choosing AI systems designed for education. For Tomás, that means first naming the goal, such as understanding when a particular test applies, and keeping that goal in view while he works. It also means picking an AI system designed for education instead of the nearest one to hand.